The review instructions in REVIEW.md of anthropic-sdk-typescript mark three kinds of code involving the API as Important findings. The first is a client-side copy of validation that the API does. The second is code that validates, reorders, defaults or drops part of a request the caller built. The third is code that fails on an enum member, union variant or field that this version of the SDK does not know.